**Specification: invariants of a history manager for background compaction**

*Scope.* A component that owns the message history of a Claude API conversation and uses background compaction (beta `compact-2026-09-04`). In this pattern a compaction request summarizes the history while the conversation goes on, and the returned compaction block is swapped in afterwards.

**I1. Snapshot at launch.** The component stores the number of messages at the moment the request is sent and gives the request its own copy of the list. In Python these are `sent = len(history)` and `messages=history.copy()`. The live history lengthens during the request, so the stored number is what tells the swap where the summarized part ends.

**I2. Append only.** From launch until resolution, new turns are added to the end of the full history. No existing message is edited.

**I3. One at a time.** At most one compaction request is outstanding. The next may begin only after the current one has been swapped in or has failed.

**I4. Success.** A response with `stop_reason` `"compaction"` causes exactly `sent` messages to be dropped from the front, with the returned message put in their place. Turns added after launch remain, in order, behind it.

**I5. Failure.** Any other `stop_reason` means that no summary was produced. The history stays whole, and the request is treated as failed for the purposes of I3.

**I6. Prompt use.** The swapped history goes out on the first request after the block arrives, so that thinking generated while the summary was being written stays valid. To meet this, each turn begins by testing whether the outstanding request has completed, and swaps before sending its own request.